**Why Remote Control can stay off although a higher settings scope allows it**

Suppose one Claude Code settings file turns Remote Control off while a file at a higher scope says to leave it on, and Claude Code still refuses `claude remote-control`. From Claude Code v2.1.339 onward, this is the expected outcome: a single `true` wins wherever it was written. Writing `false` keeps Remote Control usable only when every other settings source also leaves it on. The key that behaves this way is `disableRemoteControl`.